**Tracing a message cache miss to a changed parameter**

A developer using prompt caching with Claude Opus 5 notices that the conversation's messages stopped coming from the cache, while the system prompt and tool definitions still do. Comparing the last two Messages API requests shows one difference: the first let Claude decide about tools with `{"type": "auto"}`, and the second required a call with `{"type": "any"}`. That pattern is the expected effect of changing `tool_choice` between requests, which invalidates cached messages and nothing among the tools or system prompt.